A market-research firm has a homemade agent that gathers competitor data over long runs. Its developer maintains a hand-written loop for tool calls, a database table for past messages, a folder scheme for working files, and fragile code that coordinates several agents. Most of his week goes to that plumbing.

Claude Managed Agents on Claude Platform covers each of those pieces. It is a prebuilt agent harness that runs on managed infrastructure, and it is the option to pick over the Messages API for complex, long-running agents. Anthropic runs the tool loop and the multiagent orchestration, which replaces his loop and coordination code. Sessions keep history and files for him, which replaces the table and the folders. With the Messages API, writing the tool loop and managing conversation history would remain his job, an arrangement best suited to single-turn responses and low-level control.